**Q: I assumed that having one AI judge another AI's answers would be the hardest kind of evaluation to build. Is it worth the effort?**

That assumption is usually backwards. Claude Academy's course on Claude with Google Cloud's Vertex AI calls this setup a model grader and notes that it is often the easiest type of grader to implement. A model grader evaluates an output through an additional API call to an AI model, which gives it a great deal of flexibility. It is useful for assessing:

- Response quality
- Quality of instruction following
- Completeness
- Helpfulness
- Safety

One caution applies: model graders can be somewhat capricious and might benefit from better guidance, so treat the first version as a starting point to iterate on.